Reviewing a pull request's diff for security flaws, with its branch checked out, falls under the Scan changes job of the Claude Security plugin for Claude Code; the same job handles the branch's diff or one commit. Examining an entire repository, or just a scoped portion, is the Scan codebase job. Converting the findings of a report into patch files is Suggest patches. All three appear in the menu that opens when the user runs `/claude-security`.